A request that obliges Claude to call a tool needs a model that accepts forced `tool_choice`. Claude Opus 5.5, Claude Sonnet 5.5, and Claude Fable 5.1 return a 400 for it, so an SMS chatbot relying on this behavior runs on Claude Haiku 5.5. With the Anthropic Python SDK, the Claude API call combines `system_prompt` (the bot's instructions), `tools` (its tool definitions), and `messages` (the user's text):

```python
from anthropic import Anthropic

client = Anthropic()
MODEL_NAME = "claude-haiku-5-5"

response = client.messages.create(
    system=system_prompt,
    model=MODEL_NAME,
    max_tokens=4096,
    tools=tools,
    tool_choice={"type": "any"},
    messages=messages,
)
```

This is the call made by the SMS chatbot in the Claude Cookbook notebook "Tool choice", published May 15, 2024.